Getting a user from a web page into a Zoom meeting happens in a fixed order: a backend supplies a signature, the SDK is set up, and then the meeting is entered. Setup is the job of `init()`, and entry is the job of `join()`. The app learns how either call turned out from a success or error callback, or from a Promise that resolves. This sequence is the core workflow of the Zoom Meeting SDK for Web, as laid out in the `zoom-meeting-sdk-web` skill of the partner-built Zoom plugin.

```javascript
ZoomMtg.init({
  leaveUrl: 'https://yoursite.com/meeting-ended',
  success: () => {
    ZoomMtg.join({
      signature: signature,
      meetingNumber: '1234567890',
      userName: 'User Name',
    });
  },
});
```